**Q: Am I right that the riv2025-long-horizon-coding-agent-demo build plan wants everything in one repo, split into four folders?**

Yes. `BUILD_PLAN_TEMPLATE.md` in `anthropics/riv2025-long-horizon-coding-agent-demo`, the template for a new project's `BUILD_PLAN.md`, carries an architecture note telling projects to be structured as a monorepo, a single repository with these directories:

```
shared/    - Shared types/schemas (source of truth for API contract)
frontend/  - Client application
backend/   - Server-side handlers
infrastructure/  - IaC definitions (CDK, Terraform, etc.)
```

The types and schemas in `shared/` define the API contract that the frontend and backend both use. The client application goes in `frontend/`, and server-side handlers go in `backend/`. Infrastructure-as-code (IaC) definitions, written with a tool such as CDK or Terraform, belong in `infrastructure/`.